**Which scope puts API requests on a customer's bill**

Suppose a customer tells an app to run Claude API requests and those requests should be charged to the customer's own Claude organization. Claude Platform OAuth, which is prerelease beta software that might not suit production use, covers this with a connection between the app and that organization. The app asks for the connection with the scope `billing:attribution`, sent by itself or paired with `offline_access`. Code that still sends `org:billing_attribution` relies on the deprecated name and should move to `billing:attribution`.